**`.text` is not present on every advisor result**

Reading `.text` from the `content` of an `advisor_tool_result` block works only for plaintext advice. With the Claude API's beta advisor tool and an encrypting advisor such as Claude Opus 5.6, an unconditional read yields nothing, because the payload is under `encrypted_content`. A developer cannot read that value and can only replay it. In Python, appending the whole response content to the history replays it on the next turn:

```python
messages.append({"role": "assistant", "content": response.content})
```